Each morning a ski resort's script asks Claude Opus 5.6 for a snow report. The developer would like Claude to spend fewer tokens on it and can't tell which request field does that.

In the Claude Messages API the field is `output_config.effort`. Effort trades thoroughness against token use, and the value applies to the entire request: text, tool calls and any thinking. There is nothing to enable, because the feature is always on. A request that omits the field runs at the default level of whichever model it names. In the Python SDK:

```python
client = anthropic.Anthropic()

response = client.messages.create(
    model="claude-opus-5-6",
    max_tokens=4096,
    messages=[
        {"role": "user", "content": "Write a snow report: 12 cm overnight, 9 lifts open."}
    ],
    output_config={"effort": "medium"},
)
```